Up to 32 bundle IDs fit in a single registration when you enroll apps for App Attest authentication with Claude. The form also asks for a name, a workspace to charge for usage, and the Apple Developer Team ID. Completing it yields a `clid_...` client ID on the **Overview** tab, which your Swift code passes to `.appAttest(clientID:)` in the beta Claude for Foundation Models package. The registration is called an app integration, and it starts from the **Create app integration** button at `platform.claude.com/keys/app-integrations` in the Claude Console.

```swift
ClaudeLanguageModel(name: .sonnet5, auth: .appAttest(clientID: "clid_..."))
```